**Commercial Counsel plugin (commercial-legal)**

The Commercial Counsel plugin, named `commercial-legal` in Anthropic's claude-for-legal GitHub repository, handles in-house commercial contracts workflows. It covers six of them: vendor agreement review, NDA triage, SaaS subscription review, renewal tracking, escalation routing and business-stakeholder summaries. At its center is a team practice profile, written by a first-run conversation called the cold-start interview. Because of that profile, the plugin learns the team's own playbook of contract positions rather than a generic one.